Switching an existing workspace to Enterprise Frontier Safeguards (EFS) through the Claude Console takes a few selections followed by a save: the **Enterprise Frontier Safeguards** option, your bucket in both storage settings, and your key when you have one in use. The procedure suits existing workspaces other than the Default Workspace, those on Legacy zero data retention (Legacy ZDR), and those linked to one customer. All of the selections are made on the workspace's **Data retention** page.